**Page size when listing managed agents**

Twenty agents is the most that a default request to `GET /v1/agents` returns in a single page, and 100 is the largest page that can be requested. A caller of this List Agents endpoint, in the Managed Agents beta of the Claude API, changes the page size through the optional `limit` query parameter. The request below asks for the maximum.

```http
GET /v1/agents?limit=100
```